The idle event in Claude Managed Agents is where an app detects a refusal, meaning a request declined by a safety classifier. A refusal brings the agent's turn to an end and moves the session to idle. Two fields on the event need inspection, `stop_reason` and `stop_details`. If the type of either one is `refusal`, the turn counts as refused.